**Using remote MCP tools in batched Claude requests**

A developer who submits work to Claude as a message batch can still give those requests access to tools on remote Model Context Protocol (MCP) servers. The MCP tool calls in a batch are priced just as they would be in ordinary Messages API requests. To set this up, a request sent through the Message Batches API includes the `mcp_servers` parameter, which belongs to the MCP connector, a feature in beta.